**Strict tool calls with an open block get no error result**

A strict tool call streamed from the Claude API can leave its content block open with the input cut short, even when fine-grained tool streaming is on. Such a call should not be answered with an `INVALID_JSON` error `tool_result`, the reply otherwise used for tool input that fails to parse. The application leaves the call out of its next request and does not send the open block back. A strict tool should be run only when the stop reason is `tool_use`.